**My team ships plenty of AI-written code with light review. Does Anthropic's story about Qodo really treat that as a serious financial risk?**

It does. Anthropic's customer story on Qodo, a company that uses Claude to review and test code, argues that tools meant to speed up code generation can introduce quality risks that could cost enterprises millions if the output isn't properly reviewed. The story singles out high-risk environments such as payment systems and large-scale customer platforms. In those settings, it says, a single unreviewed bug could cascade into massive financial losses or security breaches.